**Listing details for a Claude directory connector**

Listing details are the information that a connector's entry in the Claude directory presents, including its description, categories, and icon. The developer who owns the connector edits them from the developer portal at claude.ai/directory/manage. Edits fall into two groups: some can be made directly, while others require review. The tool names shown on the listing are one example of a detail whose edit a reviewer approves.